Tomás processes a large volume of routine Zoom sales-training sessions for later analysis. No single session matters much, and he would like his listener to spend less effort retrying and pinging.

A conservative profile for cost-sensitive batch processing is part of the RTMS bot example in the partner-built Zoom plugin for Claude. RTMS means Real-Time Media Streams, the read-only media feeds that such a bot subscribes to. The profile sets:

```bash
export RTMS_CONNECTION_MAX_ATTEMPTS=3
export RTMS_CONNECTION_RETRY_DELAY_MS=10000     # 10s
export RTMS_RECONNECT_MAX_ATTEMPTS=2
export RTMS_RECONNECT_BASE_DELAY_MS=5000        # 5s
export RTMS_KEEPALIVE_INTERVAL_MS=15000         # 15s
```

With these values the bot makes 3 initial connection attempts spaced 10s apart and 2 mid-stream reconnection attempts beginning after a 5s delay. Keep-alive pings drop from the default of every 5s to every 15s. Fewer reconnect attempts match the example's tuning advice for cost-sensitive batch work.